Ingrid runs identity systems for a logistics firm whose developers use Claude Code through Vertex AI. She would like them to sign in without going through Google's command-line tool, and she needs to know what to prepare before the next update.

Claude Code 2.1.345 added Workforce Identity (Vertex AI) and Microsoft Entra ID (Foundry) sign-in to the `/login` command. It is for organizations managed in Anthropic's Enterprise Admin Console, and it replaces gcloud or az.

As a Workforce Identity admin, Ingrid has one step that must come first. Before people update, she registers with her identity provider the redirect address that ends in:

```
/gateway-sign-in/callback
```

The order matters: if her developers update while that address is unregistered, they can't sign in.